A helper method that accepts `MessageBatch` or `MessageBatchIndividualResponse` is typed for the non-beta path of the Claude Java SDK. Once the Message Batch (a set of Messages API requests processed asynchronously) needs a beta feature and is sent through `client.beta().messages().batches()`, the result classes gain a prefix, so such signatures need updating. The batch object is then a `BetaMessageBatch`, and each per-request response is a `BetaMessageBatchIndividualResponse`.

```java
// before: non-beta path
void handle(MessageBatchIndividualResponse response) { }

// after: beta path
void handle(BetaMessageBatchIndividualResponse response) { }
```